Limits on Enterprise Frontier Safeguards (EFS, in beta) deserve a review before a company applies. The Verification Portal, Anthropic's site for applying to programs, can accept an application from an organization that is unable to use EFS, Enterprise Data Controls, or the data retention exemption it requests. Two examples of these limits: an organization with HIPAA readiness turned on can't get EFS, and some Anthropic access programs can't be combined with EFS.